A research assistant built on the Claude API may quote the same set of reports over many turns and want to avoid paying full input price for them each time. Caching the top-level document blocks that hold the reports achieves this, since the references that point into them are sub-blocks with no direct caching. Keeping the referencing feature in one state matters too: flipping it on or off alters the system prompt, discarding cached system and message content while cached tool definitions survive. That switch is the citations toggle in prompt caching.